An unfinished turn with Anthropic-run tools on the Claude API has two causes worth separating. In one, the turn ran long and the API interrupted the loop in which it executes server tools such as web search; that response carries the stop reason `pause_turn`. In the other, Claude asked for one of the application's own tools, and any server tool requested in the same parallel group is held until the application replies; that response carries the stop reason `tool_use`.